Marisol teaches sourdough baking on YouTube and posts short clips between her longer lessons. She has been picking topics by instinct and wants current data about creators and videos behind her choices, inside Claude.

The vidIQ plugin, listed in the Claude plugin marketplace, is described for this purpose. Its listing reads: "Use live vidIQ creator intelligence to research YouTube and short-form video, analyze performance, and make stronger content decisions." That covers both of Marisol's formats, since the research extends to short-form video as well as YouTube, and the listing calls the intelligence live.

To get it, she goes to the vidIQ page at claude.com/marketplace/plugins/vidiq and selects "Add to Claude." The plugin's `vidiq-get-started` component handles setup, which includes checking channels and credits.